The parts-counter assistant at an auto repair chain asks for a price on brake pads. The shop's Python backend finds the price in its catalog and holds it in a variable, but the developer hasn't yet worked out how to hand it back or tie it to the right request.

Claude Managed Agents (beta) takes the answer as a `user.custom_tool_result` event. The request arrived as an `agent.custom_tool_use` event, whose `input` holds the arguments and whose `id` identifies the call. That `id` goes into `custom_tool_use_id`, and `content` is a list of blocks, not a bare string.

```python
for event in stream:
    if event.type == "agent.custom_tool_use":
        result = lookup_price(**event.input)
        client.beta.sessions.events.send(
            session.id,
            events=[
                {
                    "type": "user.custom_tool_result",
                    "custom_tool_use_id": event.id,
                    "content": [{"type": "text", "text": result}],
                }
            ],
        )
```

Here `stream` comes from `client.beta.sessions.events.stream(session.id)`, and `lookup_price` is the shop's own function returning text. Amazon Bedrock users should check Claude Managed Agents for Amazon Bedrock for differences.